`/product-legal:is-this-a-problem [question]` provides same-minute triage in the Product Counsel Plugin from Anthropic's claude-for-legal repository. Its answer is calibrated to the company's risk table, the calibration that the plugin builds from past launch reviews. The command is designed for product managers to self-serve: it answers fast and routes the matter to a real review when it should.

```
/product-legal:is-this-a-problem "Can we A/B test the pricing page?"
```